A front-end developer runs Claude Code with its sandbox on. Each time a command reaches out to the same package registry, a dialog asks whether to allow the host, and he answers "Yes" a dozen times during one dependency update. He has started to think about switching the sandbox off just to get quiet.

Updating Claude Code solves the repetition. Version 2.1.191 (June 24, 2026) improved the sandbox network permission dialog: hosts allowed with "Yes" are remembered for the rest of the session instead of re-prompting on every connection.

On 2.1.191 or later he approves the registry's host once and keeps working. The approval is scoped to that host and lasts for the current session. If the prompts still repeat on every connection, `claude --version` shows whether he is running an older release.